**Who fences in a program on a shared lab workstation?**

A university lab technician, Dr. Sato, wants to try a third-party citation tool with the group's AI assistant. She wants it to run with less access than her own account and wonders whose job that is.

The tool is a local Model Context Protocol (MCP) server, a process that the host application launches on the machine. Isolation around it is the responsibility of the host application and of whoever operates the machine, which here includes her.

The real security decisions happen before launch. One is provenance, meaning what she installs. The other is isolation, meaning how she runs it. The stdio transport that connects most local servers to their client is not a sandbox. To run the server at reduced privilege, Dr. Sato must enforce that boundary herself with a container, a sandbox or a virtual machine (VM).